**Q: What sanity checks does Anthropic's dcf-model skill run on the finished valuation? I'd like the actual ranges.**

The final validation checklist of the dcf-model skill, in Anthropic's financial-services GitHub repository, has five items for a discounted cash flow (DCF) model:

- Operating expenses (OpEx) are based on revenue, not gross profit.
- Terminal value, the value of cash flows beyond the projection period, is 50-70% of enterprise value (EV).
- The terminal growth rate is below the weighted average cost of capital (WACC).
- The tax rate is 21-28%.
- The file name follows the pattern `[Ticker]_DCF_Model_[Date].xlsx`.

The first four items test the model's assumptions and results, and the last one covers how the delivered Excel workbook is named.